A long-lived terminal session holds the working directory and command history of a developer building a school-cafeteria menu planner, and he'd rather not lose it. An hour ago he used it to manage his Claude Console organization: he unset `ANTHROPIC_API_KEY` and exported an `org:admin` token from the `ant` CLI as `ANTHROPIC_AUTH_TOKEN`. In that shell, the Claude SDK and the CLI still send the admin token on each call.

Closing the shell would undo both changes, since they exist only there. To carry on in it instead, he removes the token:

```bash
unset ANTHROPIC_AUTH_TOKEN
```

He then sets `ANTHROPIC_API_KEY` again, because his app uses it. Someone who doesn't use that variable can skip this step. The CLI's active profile is a separate matter: `ant profile activate default` restores it if `default` was active before the sign-in.